**Q: Our pilot ended and nothing went wrong. What's the tidy way to retire an MCP tunnel on Claude Platform?**

A planned decommissioning of an MCP tunnel (research preview on Claude Platform) has three steps, done in order.

1. **Stop the tunnel stack.** Run `helm uninstall mcp-tunnel -n mcp-tunnel` on Helm, or `docker compose down` on Docker Compose.
2. **Archive the tunnel.** Find it in the **MCP tunnels** list in the Claude Console and archive it.
3. **Remove the stored credentials.** On Helm these are Kubernetes Secrets; on Docker Compose the private keys and certificates are in the `data/` directory.

Following all three retires the tunnel and clears out the credentials it stored. Claude Enterprise uses a separate removal procedure.